# How to follow Claude project setup changes with the Compliance API

Connections to a Claude project's knowledge base and the creation of project tag keys both appear in the Compliance API activity feed, `GET /v1/compliance/activities`.

**1. Choose the activity types.** A sync source is an external source connected to a project's knowledge base. Three types cover it:

- `claude_project_sync_source_created`: a source was connected.
- `claude_project_sync_source_deleted`: a source was disconnected.
- `claude_project_sync_source_updated`: a source's configuration was updated.

New tag keys appear as `claude_project_tag_key_created`, which records that a tag key for Claude projects, such as a cost code, was created.

**2. Filter the request.** Pass the types in `activity_types[]`, which cannot be combined with `exclude_activity_types[]`.

```http
GET /v1/compliance/activities?activity_types[]=claude_project_sync_source_created
```

**3. Read every page.** A page can hold fewer than `limit` activities while `has_more` is `true`, so continue until `has_more` is `false`.

**4. Identify the sync source.** All three sync source types carry `claude_project_id` (the project), `claude_project_sync_source_id` (the per-project sync source) and `provider`. Group activities by `claude_project_sync_source_id` to follow one source from connection to disconnection.

**5. Expect the extra fields only where they exist.** The created and updated types have an optional `resource_descriptor`, a string or null. The updated type alone adds `config_changed`, an optional boolean or null. A `claude_project_sync_source_deleted` activity has neither field, so look to the earlier created or updated activities of the same source for a descriptor.

**6. Identify the tag key.** A `claude_project_tag_key_created` activity names the new key in `claude_project_tag_key_id`, a tagged ID such as `"tkey_01Ab..."`.